Claude Tag can work with a document store or a tracker that an admin has connected to a channel. With a document store connected in a docs or policy channel, Claude reads the current version of a document and answers from it, quoting the section and linking to it. With a ticket or project tracker connected in a team's working channel, Claude reads the tracker and the channel discussion together and reports who is blocked, on what, and for how long.